**Q: Which levels can Claude's on/off state come from in the Terraform resource for a Claude Tag Slack workspace?**

There are six. In the Anthropic Terraform provider, the `anthropic_beta_claude_tag_slack_workspace` resource reports the settings level that `enabled` (whether Claude is on) comes from in `sources.enabled`, which has these read-only nested attributes:

- `default`
- `slack_channel`
- `slack_default`
- `slack_grid_channel`
- `slack_parent_channel`
- `slack_workspace`

Some of them carry identifiers. Both `slack_channel` and `slack_parent_channel` hold a `slack_channel_id` starting with `slch_`, and `slack_workspace` holds a `slack_workspace_id` starting with `slws_`. Under `slack_grid_channel`, a `slack` attribute holds Slack's own `channel_id` and `workspace_id`.